# Code review: two Claude Code deep links with unencoded prompts

A Claude Code deep link is a `claude-cli://` URL that opens Claude Code in a new terminal window. This change uses it in both common ways: as a Markdown link in a document and as a command in a script.

The runbook step as submitted:

```markdown
[Open Claude Code in the gateway repo](claude-cli://open?repo=acme/web-gateway&q=check recent deploys)
```

The macOS script line as submitted:

```bash
open "claude-cli://open?repo=acme/payments&q=review open PRs"
```

**Comment 1, both links.** The `q` value is the prompt, and since it forms part of the URL it must be URL-encoded. Calling `encodeURIComponent` on the text in a browser console produces the value, and any URL encoder does the job as well. Please revise to:

```markdown
[Open Claude Code in the gateway repo](claude-cli://open?repo=acme/web-gateway&q=check%20recent%20deploys)
```

```bash
open "claude-cli://open?repo=acme/payments&q=review%20open%20PRs"
```

**Comment 2, the script.** `open` is the correct command here. It is built into macOS and passes the URL to the registered `claude-cli://` handler, after which a new terminal window opens with Claude Code running and the prompt filled in.

**Comment 3, the runbook.** Teams that copy this step need to replace `acme/web-gateway` with the repository slug of their own service. Add the prerequisites above the step too. Before clicking, each engineer needs the `claude-cli://` handler registered on their machine and must have run `claude` in their local clone or worktree. Without a matching clone that Claude Code has seen, `repo` opens the session in the home directory.